**I'm new to building connectors. If my server asks someone in a Claude chat to fill in a form and they wander off, how long does Claude wait, and what do I get back?**

Plan for 90 seconds. That figure applies to elicitation, the Model Context Protocol (MCP) feature for asking the person for input during a tool call, in Claude chat conversations on specification version 2026-07-28. Once the time limit passes, Claude withdraws the request. Your server then receives `cancel`, or it never gets a second call, so handle both outcomes. After `cancel`, return an ordinary result saying the request wasn't answered, so Claude can tell the person. Some conversations wait longer, so accept an answer and its `requestState` for at least four minutes after sending.